No filler reply needs to be inserted between two neighboring messages of the same role before calling the Claude API. Such neighbors are accepted, and the API treats them as one combined turn. What a TypeScript application does need to check is the start of the list: a history that opens with an `assistant` entry breaks the rule that the first message is `user`. Both points are rules of the `messages` array, the request parameter that carries the conversation.